**Q: I just installed privacy-legal from claude-for-legal and haven't configured anything. I figure I can skip setup and build my profile with `/privacy-legal:customize`. Will that work?**

It won't, because `customize` adjusts a profile that already exists. The skill tells Claude to begin by reading two files, the plugin config and the shared company profile one level up:

```
~/.claude/plugins/config/claude-for-legal/privacy-legal/CLAUDE.md
~/.claude/plugins/config/claude-for-legal/company-profile.md
```

If the plugin config does not exist, or if it still contains `[PLACEHOLDER]` values, the skill has Claude send you to setup with this message: "You haven't run setup yet. Run `/privacy-legal:cold-start-interview` first — customize is for adjusting a profile you already have."